**`user_profile_already_linked` and how to avoid it**

`user_profile_already_linked` is the error for a refused approval in Linked billing, the Claude API beta that bills customers' organizations. It occurs when a customer selects a Claude organization already linked to another of the developer's user profiles (the developer's customer records). Since the customer makes that selection while approving, the developer should ask how their teams use Claude organizations and settle which profile stands for which organization ahead of the first link.